# Reference card: two events a client sends to a session

In Claude Managed Agents (beta, header `managed-agents-2026-04-01`), a Python client that uses async tools writes to its session through one method, `client.beta.sessions.events.send`. The first argument is the session's ID, which has the prefix `sesn_`. The agent's ID, with the prefix `agent_`, doesn't go there.

| | `user.message` | `user.custom_tool_result` |
|---|---|---|
| Purpose | Says something to the agent | Returns a custom tool's outcome |
| Fields beside `type` | `content` | `custom_tool_use_id`, `content`, `is_error` |
| Timing | Can be sent while a custom tool call is still running, with async tools on | Sent when the tool's code succeeds or fails |

**A message:**

```python
client.beta.sessions.events.send(
    session_id,
    events=[{"type": "user.message", "content": [{"type": "text", "text": text}]}],
)
```

**A result**, where `run_deploy` is the application's own deployment code:

```python
try:
    text, is_error = run_deploy(tool_input), False
except Exception as error:
    text, is_error = f"Deploy failed: {error}", True
client.beta.sessions.events.send(
    session_id,
    events=[
        {
            "type": "user.custom_tool_result",
            "custom_tool_use_id": call_id,
            "content": [{"type": "text", "text": text}],
            "is_error": is_error,
        },
    ],
)
```

The value of `call_id` comes from the event stream. When the agent calls the tool, the session emits `agent.custom_tool_use`, and that event's `id` is what the result names in `custom_tool_use_id`.

Failure doesn't excuse the client from answering. A call remains open until a result arrives, so the `send` sits after the `try` block and runs on both paths. On the failing path, `is_error` is `True` and the text reports the exception.